**Auditing requests to list a plugin publicly**

Asking for a plugin to be listed in the public plugin directory produces what the Claude API platform calls a plugin directory submission. The compliance activity feed at `GET /v1/compliance/activities` keeps track of each stage of such a request. A new request is logged as `platform_plugin_directory_submission_created`, a change to it as `platform_plugin_directory_submission_updated`, and its removal as `platform_plugin_directory_submission_deleted`.